**Q: I passed `invocation["arguments"]` from a `batch_tool` call straight to my Python function as if it were a dict. What's the right way to run these?**

The `arguments` value is a JSON string, so parse it with `json.loads` first. In the Claude Cookbook pattern (March 5, 2025), `batch_tool` is a meta-tool for the Claude API that wraps several calls to your other tools. You loop over `tool_input["invocations"]`, run each one, and join the results with newlines:

```python
import json

def process_tool_call(tool_name, tool_input):
    if tool_name == "get_weather":
        return get_weather(tool_input["location"])
    elif tool_name == "get_time":
        return get_time(tool_input["location"])
    else:
        raise ValueError(f"Unexpected tool name: {tool_name}")

results = []
for invocation in tool_input["invocations"]:
    results.append(
        process_tool_call(invocation["name"], json.loads(invocation["arguments"]))
    )
output = "\n".join(results)
```

Here `tool_input` is the input of the `batch_tool` call, and `get_weather` and `get_time` are your own functions. The joined string becomes the `content` of that call's `tool_result`.